When a query fails, it is repaired; when results come back, they are verified; and row- and column-level security is enforced for whichever person asked the question. These runtime behaviors, together with choosing the right context for each question and optimizing execution for the underlying platform, are what the Claude marketplace listing for the WisdomAI plugin attributes to the WisdomAI harness, which it calls the enterprise data harness inside Claude.